When a turn ends, Claude Code prints a duration message that closes with a time like `done 6:05 PM`, and its transcript viewer shows timestamps too. To change the way those times look, for example to get a 24-hour clock, use the `timeFormat` key. It is available from Claude Code v2.1.257 onward. All four settings scopes accept it (user, project, local and managed), and leaving it out gives the default value, `"auto"`.

```json
{
  "timeFormat": "24-hour"
}
```